**Q: I thought the Python `read_resource` function from Claude Academy's MCP course always hands back a string. Mine sometimes returns a parsed object. Bug?**

That is intended behavior. The Python client's `read_resource` function in the course "Introduction to Model Context Protocol" checks the MIME type of the resource that the Model Context Protocol (MCP) server returned:

```python
if isinstance(resource, types.TextResourceContents):
    if resource.mimeType == "application/json":
        return json.loads(resource.text)

return resource.text
```

If the resource is a `types.TextResourceContents` and its `mimeType` is `application/json`, the function parses `resource.text` with `json.loads` and returns the parsed object. Otherwise it returns the raw `resource.text`. One function therefore handles both structured data like JSON and plain text documents, and its return type is annotated as `Any`.